Say that you set a base URL and an API key in your terminal for client testing, then start a self-hosted Claude Managed Agents stack from the same window. Docker Compose hands those values to the server, and the server's model calls use them. An auth token set there travels the same way. To prevent it, run `unset ANTHROPIC_BASE_URL ANTHROPIC_API_KEY ANTHROPIC_AUTH_TOKEN` in that terminal ahead of any Compose command.